**Q: I figured the half-finished answer I resend on a fallback credit retry gets the cheap cached rate too. My bill says otherwise. Should I just start over instead?**

Your bill is correct. With fallback credit, the Claude Platform beta for retrying a refused request on another model (header `fallback-credit-2026-07-01`), a partial response that you send back is billed as normal input. The cache read price applies to tokens that the refused request read from its cache.

Continuing is still the recommended way to control spend when you can do it. The fallback model writes only the rest of the answer instead of the whole thing, and server tools that already finished aren't billed again.